For a page that updates constantly, a Claude API request can force the web fetch tool to retrieve it anew. The Python example below does this by choosing tool version `web_fetch_20260309`, the earliest that supports cache bypass, and setting `use_cache` to `False`. Bypassing the cache increases latency, which is why the default of `true` suits other requests.

```python
client = anthropic.Anthropic()

response = client.messages.create(
    model="claude-opus-5-6",
    max_tokens=4096,
    messages=[
        {
            "role": "user",
            "content": "Fetch a fresh copy of https://example.com/article and summarize it.",
        }
    ],
    tools=[{"type": "web_fetch_20260309", "name": "web_fetch", "use_cache": False}],
)
print(response)
```